**Q: A teammate shared a skill with my whole group in Claude Enterprise. I deleted a shared skill last month, so why can't I delete this one?**

The skill you deleted was probably shared with you peer-to-peer, meaning directly from one colleague. Recipients can disable or delete those. A skill shared with a group works differently: recipients can only disable it. Otherwise the two look alike. Any user can share a skill with a group when group sharing is enabled, no owner approval is required, and the skill lands in each recipient's **Shared with you** section in Customize > Skills. If you don't want this one, leave it disabled or toggle it off.